**`adapters.web.decodeThreadId` in the Chat SDK × Managed Agents quickstart**

`adapters.web.decodeThreadId` is what the bridge in the Chat SDK × Claude Managed Agents quickstart (anthropics/claude-quickstarts) uses to recover a Managed Agents session ID from a Chat SDK thread ID. The bridge is the server code that connects Vercel's Chat SDK to the agent. The page creates the session before any message is sent:

```
POST /api/sessions → sessions.create()
```

It then passes the returned ID to `useChat` as its `threadId`. Since the decoded ID can be used directly as the session ID, the quickstart needs no mapping table.